Two conditions justify going past the base URL and credential when you connect Claude Code to an LLM gateway, the proxy between Claude Code and the model provider. Either your administrator named an extra setting, or your network restricts egress. Otherwise leave the extras unset. Model discovery, a credential helper, a custom header, a provider-format base URL, and disabling traffic outside the gateway path all fall in this group of additional gateway configuration.